**Code review question: a teammate put the history listing *inside* the try block of the event stream. Looks backwards to me. Shouldn't history come before `streamStreaming`?**

Your teammate has the order right. The reconnect pattern for Claude Managed Agents in the Java SDK (a beta API under `client.beta()`) opens the stream first, in try-with-resources. The open stream buffers live events while the history is being listed, and the loop reads them afterward:

```java
try (var stream = client.beta().sessions().events().streamStreaming(session.id())) {
    for (var past : client.beta().sessions().events().list(session.id()).autoPager()) {
        // record each past event's id
    }
    for (var event : stream) {
        // skip recorded ids, handle the rest
    }
}
```

An event can show up in both places, so dedupe by event id. Iterating `stream` directly needs Java SDK 3.3.0 or later.